**Q: I keep my to-do lists in Trello and I'm tired of bouncing between it and Claude. Is there an integration, and what does it actually do?**

Yes. Trello has a listing in the Claude marketplace at claude.com/marketplace/plugins/trello, under the tagline "Get things done in Trello". It describes a Trello MCP server, the component that connects Claude to Trello and supplies the tools Claude uses there. According to the listing, this server lets Claude interact with your Trello boards, cards and tasks using natural language, so you describe what you want in ordinary sentences. The listing says that once the connector is configured, you can manage your to-dos without having to switch between tabs, which is the exact annoyance you mention.